Letting the Claude API manage a long conversation's context takes three pieces in a Go program: a description of the edits, an opt-in to the beta that covers them, and a call on the beta interface. Both compaction and context editing are beta features. The edits go in `ContextManagement` and the opt-in goes in `Betas`, two fields of the Anthropic Go SDK's `anthropic.BetaMessageNewParams`. The finished struct is then sent like this:

```go
// params is an anthropic.BetaMessageNewParams with ContextManagement and Betas set
resp, err := client.Beta.Messages.New(ctx, params)
if err != nil {
    log.Fatal(err)
}
```